`request_id` and `reference_id` are two optional identifiers on an `inference_hooks_request_denied` activity from the Claude Compliance API endpoint `GET /v1/compliance/activities`. `request_id` is Anthropic's identifier for the denied request, the same value sent to the organization's Inference hooks endpoint as `request_id`. `reference_id` is the endpoint's own identifier for the scan, when it returned one, and it lets the denial be matched to the corresponding record in the inspection provider's console.